**Seeing members' progress in Claude Academy courses**

An administrator who wants to know how an organization's members are progressing through Claude Academy courses can read that data through the Claude API. Progress is stored as Academy Enrollments, each pairing a single member with a single course. The call that lists them is List Academy Enrollments, a GET request to `/v1/organizations/academy/enrollments`. It needs an Admin API key that has the `read:academy` scope, and it works only for Claude Enterprise organizations, excluding those with HIPAA readiness enabled.

```
GET /v1/organizations/academy/enrollments
```